**Question:** The agents in our Claude Managed Agents multiagent session don't all run on the same model, and one of them consults an advisor. What rate does the spending cap use, and is the advisor billed outside it?

**Answer:** Everything lands in one pot. A session budget (beta) is a hard dollar ceiling measured at public list rates, and a multiagent session gets exactly one, shared by all of its threads. Per-thread caps don't exist. No blended rate is applied either: each thread's consumption is priced at the model that served that thread. Advisor consultations sit inside the cap too. They draw down the same budget, priced at the advisor model's rates rather than the rates of the thread that asked for advice.